**Workload inventory before moving traffic to Enterprise Frontier Safeguards**

Not every workload can run in a Claude Platform workspace that has Enterprise Frontier Safeguards (EFS) on. A company approved to offer EFS to its customers can list what it runs today and mark each line against this table.

| Workload | In the EFS workspace |
| --- | --- |
| Batches, organization has Legacy Zero Data Retention (ZDR) | New batches are refused. |
| Batches, any other organization | Anthropic stores their prompts and responses outside your bucket. |
| New Claude Managed Agents sessions | Refused, along with some other features. |
| Existing Claude Managed Agents sessions | They stop accepting new messages. |
| Anything with protected health information (PHI) | Must not be sent. |
| Customers who aren't eligible for EFS | Served from a separate workspace. |

The batch rows turn on one question, so find out first whether the organization has Legacy ZDR. Even where batches aren't refused for that reason, their prompts and responses are stored outside the bucket that you connected.

The PHI row has no exception for intermediaries. EFS is not a HIPAA-eligible service and isn't covered under your Business Associate Agreement (BAA), and the rule includes PHI sent on behalf of customers.

The last row requires work ahead of time. Before serving an ineligible customer, create a workspace with EFS off and Human Review on. Human Review is an Anthropic team's review of what safety monitoring finds. If that workspace uses models that require 30-day data retention, select the **Anthropic managed** card in the Claude Console, the option for storage run by Anthropic.